**How to Invoke Qodo Skills from Claude Code**

Qodo Skills is a plugin that connects Claude Code to the Qodo platform for shift-left code review, meaning review moved earlier in development. It lets a developer fetch and enforce repository-specific coding rules ahead of a commit and resolve Qodo pull request (PR) review issues without leaving the terminal. It works with Azure DevOps, Bitbucket, GitHub and GitLab. Both jobs are started with short phrases.

**To enforce your team's standards**

1. Do this before you write or modify code.
2. Say either of these phrases:

```
get qodo rules
load coding rules
```

3. Go on to write or change the code.

**To resolve PR feedback**

1. Be on a branch that has an open pull request.
2. Say one of these three phrases:

```
resolve pr
qodo fix
fix qodo issues
```

3. Read the outstanding issues that the resolver displays.
4. Choose between manual review and auto-fix mode.

Each group of phrases comes with its own condition. For the two rule phrases the condition is timing, since they belong before the code is written or changed. For the three resolver phrases it is location, since they are meant for a branch with an open pull request. The resolver shows what remains outstanding and leaves the choice of mode to you.